Lucía, an estate agent, got tired of the morning digest on her phone and dragged it to Remove on her Android home screen. Days later she found it was still being generated and counting toward her Claude usage.

The digest is a widget made with Claude for Android (beta on the Pro, Max, and Ultra plans), fed by a scheduled task that Claude set up in the chat. Dragging a widget to Remove only takes it off the home screen. It doesn't delete the widget, and it doesn't stop the scheduled task, whose runs each count toward usage limits.

To stop the runs, Lucía deletes the task under Scheduled. Alternatively, she opens the widget's page from Artifacts, taps the menu at the top, and taps "Delete widget," which usually deletes the task too and can't be undone.